Running `/compact` early, with a description of what the user wants to do, is something Claude Code's one-million-token context leaves more time for. Anthropic's April 15, 2026 session management guide explains why it matters. Performance degrades as context grows (context rot), so the model is at its least intelligent when it compacts. Anthropic has also often found that summaries can go wrong when the model cannot foresee the direction of the work: after lengthy debugging, a side warning might be left out just before the user asks about it. The guide calls this outcome a bad autocompact.